**Q: It's Wednesday and signups look way down versus last week. Should I be raising an alarm with the team?**

Not on that comparison alone. Anthropic's `/validate-data` skill, from the data plugin in the knowledge-work-plugins repository, uses this situation as an example of incomplete period comparison, meaning a partial period compared to a full one. Signups checked on a Wednesday cover part of a week, while the prior week is complete. The skill's other example is "January revenue is $500K vs. December's $800K" when January isn't over yet. To prevent the mistake, it says to always filter to complete periods, or else compare the same day of the month or the same number of days.